**Leveling the playing field: the first lesson of the Claude SMB Tour**

In "What 1,000 small business owners taught us about AI," dated September 10, 2026, Lina Ochman, Anthropic's Head of U.S. SMB, reports what she learned on the Claude SMB Tour, a run of workshops for small business owners, and where the program goes next. Her starting point is an imbalance. Most AI tools and training, she writes, are built for large companies and venture-backed startups, although small businesses produce 44% of U.S. GDP and employ close to half of the private-sector workforce. Because Anthropic is a public benefit corporation, she counts it part of the company's job to help frontier AI reach small businesses and entrepreneurs on the same timeline as the Fortune 500.

Her first lesson is that AI levels the playing field for non-technical entrepreneurs and their employees. Eighty percent of registrants ran companies of 5 to 50 employees. Their industries leaned toward the physical economy: construction, manufacturing, logistics, trades and the professional services firms that serve them. What surprised her most was the number of owners and operators with no software background who were building tools for their own pain points.

Two of her cases come from industry. Mike Teso owns Liberty Trailers, a trailer manufacturer with three plants in Indiana, and he built a reconciliation tool for a newly acquired factory in about 15 minutes. His IT director swapped paper production schedules for live dashboards in days rather than months. Outside Dallas, field technicians at an industrial systems integrator photograph an unlabeled part on the shop floor and Claude identifies it in seconds, where the manual process used to take hours.